**A five-field attachment next to a seven-field one**

Entries in one claude.ai project attachment list can differ in shape. The sample response from the Claude Enterprise Compliance API's List project attachments endpoint includes this shorter entry:

```json
{
  "id": "claude_proj_doc_01YnT8sBcWvUtXzQpMkRfDgH",
  "created_at": "2026-04-10T08:09:11Z",
  "filename": "requirements.md",
  "mime_type": "text/plain",
  "type": "project_doc"
}
```

Beside it is `dashboard_mockup_v1.pdf`, with `mime_type` `application/pdf` and two extra fields, `size_bytes` and `md5`. The longer entry is an uploaded file, a `project_file`, and the shorter one is a plain-text `project_doc`.